Nikhil Mathew, Co-founder and CTO of the sales-asset startup Mutiny, tied the company's plans to single-attempt generation. "Being able to one-shot assets in your visual language is what opens up the next level of automation," he said. The next step, as described in Anthropic's case study on Mutiny, was proactive preparation, which means generating the right materials before the sales rep even opens the app.